# Case study: a plugin finder that was made async

An agent on the Claude Messages API had a custom tool, `find_plugins`, whose results carried `tool_reference` blocks. The team made its calls async: a first result with `status: "running"`, then late results (results that follow an earlier one for the same call), either progress updates or one that ends the call. Requests began to fail with the 400 error ``a `tool_result` that holds a `tool_reference` block``.

A call that returns these blocks accepts one result only. A running or late result can't hold one, even as its sole block. A final result can hold them only alone; other content beside them returns `cannot be mixed with other content`.

The team sorted the failures by position.

- **First result.** They waited for the tool to finish and sent one final result with nothing but the blocks.
- **Progress update.** They removed the blocks and dropped any update left with no content. When that emptied the `user` message, they sent no request until the call's next result was ready.
- **Late result ending the call.** They removed the blocks, and where `content` became empty, they added short text on how the call ended.

The last two repairs lose information, because Claude doesn't receive what is removed. In one conversation Claude might have needed the blocks, so the team turned that single call into an ordinary call: its first result became one final result with only the blocks, and its late results were deleted. A separate `run_build` call stayed async, and the wait tool stayed in `tools`. Such an edit invalidates the prompt cache from the first edited message on and can fail the prefix check when responses have thinking blocks.